**How to turn past proposals into drafting material with the grant-rfp-writer skill**

The grant-rfp-writer skill in Anthropic's Small Business plugin regards past applications and proposals, won and lost alike, as the single most valuable input to every future draft. It tells Claude to handle them in the following way while building the organization profile, the record of the applicant that later steps read.

1. **Gather the documents.** They can come from Drive, M365 or uploads. The store must be confirmed as the organization's own and searched by the organization's name, following the plugin's `shared/tenant-scope.md` file.

2. **Index every submission.** Each entry records the funder or agency, the opportunity title and number, the date, the amount requested and the outcome. The score or debrief is added if there was one.

3. **Extract the pieces that can be reused.** The skill names seven kinds:
   - organizational background and history boilerplate
   - program descriptions, sorted by program
   - staff bios
   - past performance write-ups, sorted by contract or grant
   - logic models, theories of change and evaluation plans
   - budget narratives and standard cost categories
   - letters of support, with a note of who provided them

4. **Read the losses closely.** In the skill's words, "Losses are more instructive than wins." A debrief, meaning the feedback given on a submission, can show exactly what needs rebuilding. The skill's illustration is a debrief reporting that the past performance section scored 12 of 40. According to the skill, most organizations file the loss and never read it again.